**Root `.claude/settings.local.json` for personal `Read` deny rules**

`.claude/settings.local.json` at the repository root is where Claude Code `Read` deny rules go when they should apply only to you. Such rules, listed under `permissions.deny`, block Claude from opening matching files. This file loads in every CLI session inside the repository, whichever directory you start from. The exception is the cases where Claude Code doesn't use the repository root, such as on Windows.